Throw or log: a TypeScript loop over Claude's tool runner (the beta SDK helper for automatic tool execution) has those two options after spotting a failed tool. A throw ends the run, while `console.error` records the failure and leaves it for Claude. Either way, look for blocks of type `tool_result` with `is_error` set, and guard against a missing result or string content first. The results come from `generateToolResponse()`, called on `tool_use` turns only.

```typescript
for await (const message of runner) {
  const toolResultMessage =
    message.stop_reason === "tool_use" ? await runner.generateToolResponse() : null;

  if (toolResultMessage && typeof toolResultMessage.content !== "string") {
    for (const block of toolResultMessage.content) {
      if (block.type === "tool_result" && block.is_error) {
        throw new Error(`Tool failed: ${JSON.stringify(block.content)}`);
        // Alternative: console.error(`Tool error: ${JSON.stringify(block.content)}`);
      }
    }
  }
  console.log(message.content);
}
```